The `content_block` field of a `content_block_start` event tells a client what kind of block the Claude Messages API is about to stream. For a tool call, it holds four things: the type `tool_use`, the call's `id`, the tool's `name`, and an `input` that is still an empty object. The arguments are not in this event; later deltas deliver them.

```sse
event: content_block_start
data: {"type":"content_block_start","index":1,"content_block":{"type":"tool_use","id":"toolu_01T1x1fJ34qAmk2tNTrN7Up6","name":"get_weather","input":{}}}
```